An eval health checklist for a Claude-powered app covers five areas: task design, harness design, metrics hygiene, grader design, and whether the eval can detect the change being tested. An eval here means a set of inputs, a runner that sends them through the app, and a grader that scores each output. The checklist has three uses. During construction, its items are requirements that the runner, grader and case set meet by default. For an existing eval, it is the verification procedure. Before the first full paid pass, it is run once more against what was built.